Once you're confident that a self-hosted Claude Managed Agents server owed you a risk detection message, there are two diagnostic actions. One is sending a test email. The other is searching the server log, which you should do before any restart of the server. The text to look for is `risk detection email` and `refused some addresses`.